**Plan: Claude Opus 5.5 does the planning, then Claude Sonnet 5.5 continues the same conversation. Does Sonnet see the planner's thinking?**

It does not. Claude Sonnet 5.5 cannot read thinking blocks from Claude Opus 5.5, Claude Opus 5, or any Claude Fable or Claude Mythos model. Those blocks are dropped from the call with the reason `model_binding_mismatch`, and the request still returns 200.

The opposite order keeps the reasoning. Claude Opus 5.5 reads Claude Sonnet 5.5's blocks: on 2026-10-14, that move on the Claude API was observed returning `input_transformations` as `[]`, meaning nothing was dropped. The same reading rules apply on every platform that offers both models. Keep in mind that Claude Sonnet 5.5's blocks also stay with the account that produced them or one linked to it.